An analyst at a shipping firm generates live charts in her own software and wants them to appear in a meeting the way a presenter's shared screen does.

For the Zoom Meeting SDK on Windows, this is a virtual screen share, built by implementing `IZoomSDKShareSource`, which is declared in `<rawdata/rawdata_share_source_helper_interface.h>`. The example in the Zoom plugin (partner-built/zoom-plugin in anthropics/knowledge-work-plugins) overrides two callbacks. `onShareSendStarted` receives an `IZoomSDKShareSender*`, stores it, and launches a detached thread that sends frames. `onShareSendStopped` sets the stored sender to `nullptr`. Because the send loop runs only while the sender is set, clearing it ends the loop.

```cpp
void onShareSendStarted(IZoomSDKShareSender* pSender) override {
    share_sender_ = pSender;
    std::thread([this]() { SendShareFrames(); }).detach();
}

void onShareSendStopped() override {
    share_sender_ = nullptr;
}
```

Inside `SendShareFrames()`, the loop condition is `while (share_sender_)`.